**Tracking a Zoom meeting's status and headcount from webhooks**

Knowing whether a meeting is running and how many people are in it takes four webhook events. A `meeting.started` event moves the status to `in_progress`, and `meeting.ended` moves it to `ended`. Each `meeting.participant_joined` raises the count by one. Each `meeting.participant_left` lowers it by one, but the count never goes negative:

```ts
current.participants = Math.max(0, current.participants - 1);
```

This mapping from events to meeting state is performed by `projectEvent`, found in the Zoom plugin's distributed meeting reference in the anthropics/knowledge-work-plugins repository.